Where do MCP servers and skills belong when building with Claude Managed Agents (beta)? It might seem natural to look in the environment, but the environment is the configuration for where sessions (running agent instances) execute, either an Anthropic-managed cloud sandbox or a self-hosted one. MCP servers and skills sit alongside the tools, the system prompt and the model, and together these make up the agent.